Do outsiders use something your company built on Claude, and can they prompt the model? Your product team should be ready with both answers, a product link, and a brief description. Cloud admins, for their part, should gather identifiers for every Azure subscription, AWS account, Google Cloud project (by project number), and additional Claude organization that uses Claude. These details go into the application for Anthropic's Enterprise Frontier Safeguards, which is in beta.